After a 400 about a thinking block "bound to a different conversation", the developer of a real-estate listing writer on Claude Opus 5.6 follows the error's suggestion and adds this to the request:

```json
"thinking": {
  "type": "adaptive",
  "block_binding": {"prefix_mismatch_behavior": "drop_block"}
}
```

Now the Claude API returns a different 400, ending `block_binding: Extra inputs are not permitted`. The field is spelled correctly; what is missing is the beta header. `thinking.block_binding` controls how the API treats thinking blocks that fail the history-editing check (the system prompt, tool list, or an earlier message changed since they were produced), and it belongs to the beta `thinking-binding-controls-2026-08-01`. Sent without that header, the field is rejected. The fix is to resend the same body with this added:

```
anthropic-beta: thinking-binding-controls-2026-08-01
```